# Questions and Answers: Page Images, Resolution and Memory

These answers draw on the advanced reference in the pdf skill of the research agent in Anthropic's claude-agent-sdk-demos repository.

**How is a single page turned into a PNG?**
The reference uses pypdfium2, a Python binding for the PDFium library, imported with `import pypdfium2 as pdfium`. The steps are to open the file with `pdf = pdfium.PdfDocument("document.pdf")`, take the first page with `page = pdf[0]`, and render it with `bitmap = page.render(scale=2.0, rotation=0)`. Calling `img = bitmap.to_pil()` yields a PIL Image, and `img.save("page_1.png", "PNG")` writes it out.

**What does `scale` control?**
It sets the resolution of the rendered bitmap. The example marks `scale=2.0` as the higher-resolution setting.

**When is high resolution appropriate?**
The reference advises high resolution for final output and low resolution for previews.

**Is rendering the quickest route to a PDF's images?**
No. For image extraction, the reference says `pdfimages` is much faster than rendering pages.

**How can a long document be handled in smaller pieces?**
The memory management tip is a function with the signature `process_large_pdf(pdf_path, chunk_size=10)`. It opens the file with `PdfReader`, counts `total_pages`, and steps through `range(0, total_pages, chunk_size)`. Each chunk ends at `min(start_idx + chunk_size, total_pages)`. The pages of a chunk go into a new `PdfWriter` through `writer.add_page(reader.pages[i])`, and the writer saves a separate file named `f"chunk_{start_idx//chunk_size}.pdf"`.

**What does that produce for a 25-page file?**
With the default chunk size of 10, the loop starts at indexes 0, 10 and 20. It writes `chunk_0.pdf` and `chunk_1.pdf` with ten pages each and `chunk_2.pdf` with five.